A parcel-locker company is migrating to a fresh Kubernetes cluster, and the signing key that it generated for claude.ai's connection to its locker-status server is already in the secrets manager. Does the new cluster need another one?

Not necessarily. The company's Claude Enterprise MCP tunnel uses "Your own CA", the option where you create a certificate authority (CA) and give it to the stack's setup component. A CA made earlier for this option can be used again, as when several clusters share it, if two conditions hold: it is active on the tunnel, and setup hasn't refused it.

When both are true, the engineer takes the existing `ca.crt` and `ca.key` and skips two steps, creating a CA and adding it to the tunnel. Work resumes at giving the CA to the setup component through the `tunnel-ca` Secret. Afterward, the working copy of `ca.key` gets deleted.